**Stable cursors and bad cursors on an MCP server**

Anyone writing a Model Context Protocol (MCP) server that splits lists into pages issues tokens, called cursors, that mark positions in a result set, and may later receive a token that is not valid. The cursors it hands out ought to be stable, and an invalid one ought to be dealt with gracefully. Specification version 2026-07-28 states both points as SHOULD guidelines for servers implementing pagination.